**`advisor_called`: a flag that stays true once set**

`advisor_called` starts as `False` in the Python nudge loop for Claude's beta advisor tool and is refreshed after every response. An advisor consultation shows up as a `server_tool_use` block named `advisor`, and the `or` preserves a positive result from any earlier turn.

```python
advisor_called = False

# after each client.beta.messages.create(...) call:
advisor_called = advisor_called or any(
    block.type == "server_tool_use" and block.name == "advisor"
    for block in response.content
)
```

The loop sends its nudge, a user message reminding the executor model to consult the advisor, only while this value remains false.